The sole developer at a tutoring startup wants her own system to be told when someone clicks one of the company's short web addresses. She also needs to see which notifications are already set up and to switch off any that are obsolete.

Click webhooks, automated notifications triggered by clicks, are the answer, and the Linkly connector for Claude can configure them. Linkly is a link-management and analytics platform. Its connector provides six webhook tools, which fall into two parallel sets covering list, subscribe and unsubscribe. One set is `list_webhooks`, `subscribe_webhook` and `unsubscribe_webhook`. The other has "link" in each name: `list_link_webhooks`, `subscribe_link_webhook` and `unsubscribe_link_webhook`. The list tools show her what exists, the subscribe tools add a webhook, and the unsubscribe tools remove one, all within her authenticated Linkly workspace.